**Can public scores tell me whether a new model is better for my research?**

*I usually read the published benchmark numbers when a model is released and switch if they're higher. Isn't that enough?*

Claude Academy's AI Fluency for Scientists (beta) course says it is not. New models appear often, and their public scores reveal little about your own work. The course teaches you to build a benchmark of your own, meaning a repeatable way to measure whether AI is improving at the tasks you care about. It also has you decide ahead of time what you will do once AI does get better at them. With that benchmark ready, you can tell within minutes whether a new model is better at your work.